# Design note: the reach of a Read deny rule in Claude Code

A `Read` deny rule in Claude Code covers more than a direct read of the path it spells out. Three behaviors determine how far it extends.

**Exceptions stay within their source.** A deny or ask pattern starting with `!` is a gitignore negation, which subtracts its matches from `path` or `./path` rules listed earlier. One `deny` list holding `Read(*.env)` and then `Read(!sample.env)` blocks names ending in `.env` at every depth while sparing files called `sample.env`. Reversing the order removes the exception, since a leading `!` rule carves nothing out. The subtraction never crosses sources. If managed settings or some other settings file denies `Read(./.env)`, then adding `Read(!.env)` to project settings or to `--disallowedTools` leaves that deny intact.

**A symlinked directory is covered at its real location too.** On macOS and Linux, a deny or ask rule that uses a `//`, `~/`, or `/` pattern through a symlinked directory applies at both locations. macOS resolves `/etc` to `/private/etc`, so `Read(//etc/**)` stops `/private/etc/hosts`. Versions earlier than v2.1.268 didn't apply such a rule to a path given by its real location.

**Attachments are filtered.** Content can enter a conversation without a tool call from Claude, and the rule checks that content by its named path and by the file it resolves to. A match on either one keeps the attachment out. This covers `@`-mentioned files and directories, images whose path is pasted or dragged into the terminal prompt, and files re-read after changing on disk. A refused `@`-mentioned file leaves nothing behind, and directory listings omit covered names. IDE context, meaning the selection and open-file information a connected IDE shares with a terminal session, is filtered on a best-effort basis only.